Paid social reports that span several platforms, along with campaigns, budgets, rejected ads and pixels, make up the scope claimed by one Claude marketplace listing for social advertising. That listing belongs to Social Ads by OG, a plugin that works in Claude on a user's live TikTok, LinkedIn, Meta, Snapchat, Pinterest and Reddit ad accounts.